**Policy and patch tools in the Automox MCP server**

The Automox MCP (Model Context Protocol) server for Claude includes a group of tools for policies and patches. Among them are `apply_policy_changes`, `clone_policy`, `delete_policy`, `create_policy_window`, `check_window_active`, `assign_policies_to_saved_search`, `decide_patch_approval` and `apply_remediation_actions`. These eight appear in the tool list on the plugin's Claude marketplace page and are part of the server's 133 MCP tools.